**All our integration tests pass on Claude Fable 5.2 after the move from Claude Opus 5.5. What could still differ without raising an error?**

Check `effort`, the parameter that controls how deeply the model thinks. Its default is `medium` on Claude Opus 5.5 and `high` on Claude Fable 5.2, so any request that omits it now runs one level higher. The request succeeds, and the difference appears only in cost, latency and results.

To finish the migration:

1. Set `effort` explicitly.
2. Re-run your effort sweep, comparing levels on your own evals.
3. Re-baseline cost and latency.
4. Review the system prompts, skills and other instructions that you carried over from the earlier model.